A developer shipping an open-source meeting-notes tool wants first-time users to see a friendly "please add your key" message. He writes a handler that watches for an HTTP 401, tests it on a clean laptop with nothing configured, and the tool crashes without ever reaching that handler.

When no credential is configured, the Anthropic Python and TypeScript SDKs fail before sending the request. The Claude API never sees a call, so no 401 `authentication_error` response exists to catch.

The tool needs to treat the missing credential as a separate, local failure. Its setup message can offer two routes: set the `ANTHROPIC_API_KEY` environment variable, or run `ant auth login` with the `ant` CLI and leave the client constructor empty. The 401 handler remains useful for credentials that do get sent and rejected, such as a revoked or deleted key.